**Path placeholders in a Claude Code plugin's MCP configuration**

`${CLAUDE_PLUGIN_ROOT}`, `${CLAUDE_PLUGIN_DATA}` and `${CLAUDE_PROJECT_DIR}` are path placeholders for the Model Context Protocol (MCP) servers that a Claude Code plugin bundles. In order, they resolve to the plugin's installation directory, the plugin's persistent state directory, and the stable project root. For `stdio` servers, substitution covers `command`, `args` and `env`. For `http`, `sse` and `ws` servers, it covers `url`, `headers` and `headersHelper`.

```json
{
  "command": "${CLAUDE_PLUGIN_ROOT}/servers/db-server",
  "args": ["--config", "${CLAUDE_PLUGIN_ROOT}/config.json"]
}
```